The head of a twelve-adviser practice has two complaints on her desk. Reports look different depending on who prepared them, and yet one client says his is far too long while another wants to see every position.

Two notes in the client-report skill, part of Anthropic's anthropics/financial-services repository, apply together here. The first says that reports should be consistent across clients and that a standard template should be used. The second says to match the level of detail to the client, because "some want every holding, others want a one-page summary".

In practice, all twelve advisers work from the same template, and the amount of detail is what changes from client to client. The client who wants every position gets the full holdings detail, and the one who finds the report too long can be given a one-page summary.